# Case study: a labeling product works out its ZDR prerequisites on Claude Platform

A vendor sells a service that uses Claude to label product photos for retailers. The retailers' staff see the labels but have no way to direct or prompt the model. Those staff are end users: people outside the vendor's company who use its service. The vendor's operations lead, Priya, is working out what offering zero data retention (ZDR) would involve.

**The offerings.** Since end users can't prompt the model, Priya classifies each offering in the product. The vendor can go without the **Platform Zero Data Retention terms** for those offerings only if its Anthropic account team confirms it has nothing but non-promptable ones. She also puts three questions to the account team:

1. How does the ZDR eligibility check apply here?
2. How should traffic be separated?
3. How many user profiles are needed?

**The workspaces.** Separating traffic by workspace requires Legacy ZDR, so Priya looks at a new workspace's setting on the Data retention page (platform.claude.com/data-controls/retention). Workspaces in an organization without Legacy ZDR have standard data retention, which is what she sees. She adds Legacy ZDR to her list for the account team.

**The signer.** In case the terms turn out to be needed, she checks who could accept them. The vendor has three organizations linked in the Verification Portal: two on the Claude API and one on Claude Platform on AWS. The person accepting must be an admin of both Claude API organizations. The AWS one is exempt from that requirement, as organizations on Claude Models on Google Cloud (Anthropic managed) or Microsoft Foundry would be.